Nobody waits inside a museum's cataloguing pipeline: a script feeds object records to the model back to back until the queue is empty. Its author picked the longest storage option for the repeated prompt, assuming longer was safer.

For uninterrupted work, that choice of prompt cache duration cost the most in Anthropic's tests. On a 20-issue triage job without pauses, Claude Fable 5.1 averaged $3.09 USD per session with the 1-hour cache. The 5-minute cache came to $2.42 USD, and the 5-minute cache with keep-alive requests (`max_tokens: 0` re-sends of the unchanged prefix) came to $2.29 USD. Claude Fable 5.2 averaged $2.66 USD, $2.18 USD, and $2.23 USD in the same order.

A 1-hour write is priced higher than a 5-minute write: $16 USD against $10 USD per million tokens on Claude Fable 5.2. The museum's script should use the 5-minute cache.